In a bus operator's Java maintenance system, a work order created by Claude shows up with a long fault description but no vehicle number, although that field is required.

The tool has eager input streaming switched on, which makes the Claude API stream tool input without validating it. Some SDK tool helpers do not close that gap. Java's annotated tool classes, Go's struct tags and Ruby's `BaseTool` let a missing required field through. TypeScript `betaTool()` and PHP's `BetaRunnableTool` hand `run` whatever was parsed.

With any of these Tool Runner (beta) helpers there are two choices. The developer can validate inside `run`, confirming that the vehicle number is present before anything is saved. Alternatively, `eager_input_streaming` stays off for that tool, so the API buffers and validates each parameter first. TypeScript `betaZodTool` and Python `@beta_tool` on a function with typed parameters validate automatically and never call `run` on failing input.